**Six views of a Tres Finance organization's transaction counts**

An organization's activity is summarized under six headings: WALLETS, TAGS, ASSET CLASSES (verified), ASSET CLASSES (unverified), FINANCIAL ACTIONS, and WALLET x ASSET CLASS. Every heading is followed by counts, with lines such as these for a wallet, a tag, and the cross-tab:

```
  <platform>:<identifier> (<name>) | X txs
  TAG_NAME: X txs
  <wallet> → Asset1 (X), Asset2 (Y)
```

That layout is the format of `transaction_profile.txt`, which Claude writes under the `tres-erp-rule-suggestions` skill of the TRES Finance plugin for Claude Code unless the user chooses to skip it.